**`block.type` in Claude extended thinking responses**

`block.type` identifies each content block in `response.content` when Claude uses extended thinking through the Messages API. A `"thinking"` block keeps its text in `block.thinking`. A `"text"` block keeps the final answer in `block.text`. A `"redacted_thinking"` block keeps encrypted content in `block.data`. This Python SDK loop, as used with Claude Sonnet 5.5, reads the correct field for each type:

```python
for block in response.content:
    if block.type == "thinking":
        print(block.thinking)
    elif block.type == "redacted_thinking":
        print(len(block.data))
    elif block.type == "text":
        print(block.text)
```